Suppose an agent overwrites a good note with a wrong one in a Claude Managed Agents memory store (public beta), the workspace-scoped collection of text files that persists across sessions. The earlier state can still be inspected, because every mutation of a memory produces an immutable snapshot. Those snapshots let you audit what happened and roll the memory back to a prior point. The platform calls them memory versions, and their IDs carry the prefix `memver_...`.